In-region only is a label on certain AWS regions for Claude in Amazon Bedrock. It means the region supports direct single-region routing without an inference profile, which is the mechanism for routing across several regions in a geography. Seven regions carry the label: `ap-northeast-1` (Tokyo), `ap-southeast-4` (Melbourne), `eu-north-1` (Stockholm), `eu-west-1` (Ireland), `us-east-1` (N. Virginia), `us-east-2` (Ohio), and `us-west-2` (Oregon).